# Four habits that corrupt an eval-driven Claude cost search

The search in question tests cells, each a Claude model tier at an effort level, against a quality floor. A passing cell becomes the incumbent, and cells projected to cost more than it are pruned.

**Choosing the floor after seeing results.** Reading the baseline mean afterwards and calling it the bar is not valid. Register the floor before round 1, together with its rationale; the baseline's best repeat is one option. One measured migration placed the floor above the mean, since a lone run landing at or just below the mean is equally likely to reflect below-baseline quality, and proves nothing about parity.

**Treating both kinds of error as equal.** A false fail is cheap, because the search just tries the next effort level up. A false pass is expensive. The lucky cell sets the cost bar and the true winner is pruned against it. Seeing a lower tier fail afterwards does not validate the pass, and by the time the final confirmation exposes it, the pruned cells are gone.

**Estimating cost from intuition.** Projections need measured token profiles, at the candidate's own effort, multiplied by the tier's token prices. Priors alone are never enough. Early projections in one measured program came in about 2× optimistic, and optimistic estimates under-prune: cells that should be excluded stay eligible.

**Erasing pruned cells from the plan.** Pruning is calibrated deferral. It reflects the projections available at the time, so a pruned cell stays on record and is re-admitted if those projections recalibrate.

The measurements quoted here indicate what to expect, and each app should re-measure on its own eval.